CodeRabbit selected Claude for its code review platform after evaluating multiple AI models. Anthropic's case study of the company gives three reasons for the decision. It cites Claude's superior context management across large repositories, Claude's ability to translate complex technical concepts into clear explanations, and Claude's security reasoning, which it describes as exceptional and as producing minimal false positives (alerts about problems that are not real).